**Worked Example: Pre-Call Prep with HubSpot in Claude**

An account manager has a customer call coming up and has added the HubSpot integration from the Claude marketplace (claude.com/marketplace/plugins/hubspot). The integration brings HubSpot customer context into Claude, and its tagline reads "CRM context for every answer, insight, and action." Pre-call prep is one of the uses that its listing names, alongside pipeline reviews, campaign attribution and full account visibility. The pairings below match her questions to tools by their names.

**"What do we have on this company?"** The CRM (customer relationship management) record tools are the relevant group. The names `search_crm_objects`, `get_crm_objects` and `query_crm_data` all point to finding or retrieving CRM data.

**"Who owns the account?"** The record group also includes `search_owners`.

**"What has been said so far?"** Three communication tools are included: `search_communications`, `search_conversations` and `get_conversation_channel_metadata`. Communications and conversations each have their own search tool.

**"How is this customer grouped?"** A segment is a defined group of records. The integration includes `query_segments` and, as its management counterpart, `manage_segment`. The first name is plural and the second is singular.

**"Record what changed after the call."** The fifth record tool, `manage_crm_objects`, is the one in that group named for management.

Across these questions she has touched all five record tools, both segment tools and all three communication tools. The marketplace listing describes the integration she is using as permission-aware, real-time and secure.